The `created_at` field on a chat message in the Claude Compliance API means different things depending on the message's `role`. On a user message, it records when the message was sent. On an assistant message, it records when Claude finished generating the message. These messages come from the Get chat messages endpoint, available to Claude Enterprise organizations, which sorts its `chat_messages` array by this field.